**Claude Chat: where does it run, and does it forget me each time?**

Claude Chat is available across the Claude apps, which means web, mobile and the desktop app. It doesn't have to start from zero each time, because it remembers you across conversations through the feature called Memory. Chat also starts instantly. Those three traits (instant start, availability on web, mobile and desktop, and Memory) support its role as the mode for one-off questions and for thinking through a problem with Claude, as opposed to Claude Cowork, the mode for delegating a whole job across your files and tools.